**One readable-folder list for everyone, with personal blocks intact**

Kwame administers workstations for an architecture firm's small software group. He wants the company alone to decide which paths get read allowances in the Claude Code sandbox. One developer objects: she blocks reads of a scratch folder in her own settings and doesn't want to lose that.

The key `sandbox.filesystem.allowManagedReadPathsOnly` satisfies both. When it is `true`, Claude Code respects only the `filesystem.allowRead` paths that come from managed settings, the policy the organization deploys. `denyRead` continues to merge from all sources, so the developer's block still counts.

```json
{
  "sandbox": {
    "filesystem": {
      "allowManagedReadPathsOnly": true
    }
  }
}
```

Kwame has to put this in a managed source such as `managed-settings.json`. The key is managed-only, and Claude Code gives it no effect in user or project settings files.